Claude Mythos 5 requires verification before it can be used. Only organizations verified through one of Anthropic's verification programs have access to it, and the Cyber Verification Program is one example of such a program. An organization that wants access to Claude Mythos 5 requests it by applying to the program that covers its use case.